Contracts and redundant spending each lend their name to two tools in a Claude marketplace plugin listing. Redundant spend appears in `get_redundant_spend` and `list_redundant_spend`, while contracts appear in `query_contract_documents` and `list_contracts`. The provider of these four tools is Tropic, whose listing on claude.com concerns what buyers pay for software and AI.